**Claude Tag and the Compliance API**

Claude Tag, which brings Claude into Slack, gained a new Compliance API record in the Claude Code 2.1.340 changelog. The record is created when Claude is first added to a Slack channel or first used in one. It is available on Enterprise plans, and it comes with Slack IDs.